A dentist phones her advisory firm in April. She remembers depositing money in February and seeing a charge in March, and she wants one place that shows everything that moved in or out during the quarter.

That place is the activity summary, step six of the client-report skill in Anthropic's anthropics/financial-services repository. It covers five items:

- Trades executed during the period
- Contributions and withdrawals
- Dividends and interest received
- Fees charged
- Rebalancing activity

Her February deposit belongs under contributions and withdrawals, and the March charge, if it was a fee, belongs under fees charged. The skill's report structure gives the activity summary one page, placed after the market commentary and before the planning notes. The page only reports what happened: the repository's README states that its agents do not execute transactions.